**Our team wants Claude Code's worktrees to live somewhere other than inside the repo folder. Can we change where `--worktree` puts them, or are we stuck with the default?**

You can change it with a `WorktreeCreate` hook. By default, Claude Code creates worktrees with `git worktree` under `.claude/worktrees/`. A `WorktreeCreate` hook, configured in `settings.json`, replaces that default logic entirely, so your own command decides how the working directory is created and where it goes. The hook reads the worktree name from JSON on stdin and prints the directory path for Claude Code to use as the session's working directory.

Because the hook takes over from the git behavior, the `.worktreeinclude` file (which copies gitignored files such as `.env` into new worktrees) is not processed with `--worktree`. Copy those files inside the hook script.